A developer at a small security consultancy was asked to build a cybersecurity application on CrowdStrike's Falcon platform. She used Claude every day and wondered whether something existed to give it development know-how for that platform, since her project would need screens, data storage, backend code and connections to outside services.

The CrowdStrike Falcon Foundry plugin, listed in the Claude plugin marketplace on claude.com, addresses that need. It supplies development skills for building cybersecurity applications on the Falcon platform. Its coverage spans UI development, collections, functions, workflows, API integration, security patterns and debugging workflows, which matches the parts of her project. To use it, she installs the plugin from its marketplace page and then describes to Claude the app she wants to build.